The "Fast Decision Tree" in the Zoom plugin for Claude's Meeting SDK Web runbook maps symptoms to likely causes, and its first branch covers 401 and signature errors. It reads: "401/signature errors -> backend signature claims/time skew/app credentials mismatch." The places to look are therefore the claims in the backend-generated Meeting SDK signature, time skew, and whether the Meeting SDK app credentials (Client ID and Secret) match.